Which organization are you signed in to? Settle that before anything else if the Verification Portal for Claude Platform won't let you link a cloud account for lack of admin rights. A wrong organization means reopening the portal in the one you want to link from. In the correct organization, someone with a role that can link accounts clicks **Try again**, and anyone without it hands the task to a colleague who holds that role. The message these steps resolve is “Admin access needed”.